A project manager finds a reference number on a note from the finance team and is asked to get it closed against a crypto payment. She isn't sure whether it refers to money owed to the company or money the company owes.

Starting from an invoice or bill ID or number is Branch B of the `tres-invoice-bill-matching` skill, part of the TRES Finance plugin for Claude Code. The skill accepts an identifier even when the user is unsure of its kind. Claude resolves it by trying the TRES query `erpInvoices` first and then `erpBills` if it is not an invoice. The order reverses if the user said "bill", as in "Bill 9988". Should the lookup by `id` return nothing, Claude retries with `freeText: $userInput`, passing what she typed. The `freeText` filter also handles loose forms such as "INV-123".